**Attached skills and repository-loaded skills**

Skill delivery in Claude Managed Agents (beta) takes one of two forms. Skills, which are reusable packages of domain expertise, can be attached through the agent's `skills` array, as in this Python SDK call:

```python
agent = client.beta.agents.create(
    name="Financial Agent",
    model="claude-opus-5-6",
    system="You are a financial analysis agent.",
    skills=[
        {"type": "anthropic", "skill_id": "xlsx"},
    ]
)
```

They can also be loaded from a GitHub repository mounted on the session. Either way, the agent uses a skill automatically when it is relevant to the task at hand.